# A conversation about an alert on Claude's `input_transformations`

Two engineers were reviewing alerts for an agent on the Claude API that replays `thinking` blocks. They sent the `thinking-binding-controls-2026-08-01` beta; without it the response has no `input_transformations` and drops are silent.

**Ravi:** The alert fired all night, and it was `model_binding_mismatch` almost every time.

**Lena:** Those followed our model switches. A thinking block's signature records the model that produced it, and the model check drops a block that the current model cannot read. Such entries are expected and unbilled. Take them out of the alert.

**Ravi:** What should page us, then?

**Lena:** Of the two binding mismatches, only `prefix_binding_mismatch` is a finding about our harness. It comes from the prefix check, which asks whether the conversation before the block is unchanged.

**Ravi:** I also see `thinking_mismatch_allowed` on the batch worker, and those requests succeeded.

**Lena:** That worker never sets `prefix_mismatch_behavior`. With the field unset, the check can be merely recorded, which is what that name tells us. A later request can get a 400 in its place.

**Ravi:** It has run for weeks with no error.

**Lena:** One result with the field unset promises nothing about the next one, and that includes requests we move to a new organization or cloud account. Defaults differ by model and by surface, so we should not rely on them in production.

**Ravi:** So I set the value explicitly on the worker.

**Lena:** Yes, and keep watching the entries or the 400s. Open a ticket for the edit in its history too.